Connecting a client such as Claude or VS Code MCP-capable tooling to Zoom's remote MCP (Model Context Protocol) server means using Streamable HTTP/SSE as the transport. Depending on how the client is set up, a local stdio mode may also be available, though routing to remote Zoom MCP assumes HTTP/SSE. These client and transport constraints are stated in "APIs vs MCP Routing", a guide in the Zoom plugin in Anthropic's knowledge-work-plugins repository.